**Following `OLD` and `NEW` through a no-gap MCP tunnel change**

Two shell variables hold the no-gap procedure together for a Claude Enterprise MCP tunnel on one Docker Compose host. The procedure runs a second Compose project beside the first, and its commands use the variables to say which project they address. All five steps run in one shell in the install's deployment directory: make the change, start the new proxy, start the new tunnel client, test the new project, and stop the first project.

**Where they are set.** Step 2 records both names and starts the new proxy.

```bash
OLD=$(docker compose config | sed -n 's/^name: //p'); NEW=mcp-tunnel-$(date +%s)
docker compose -p "$NEW" up -d mcp-proxy && sleep 5 && docker compose -p "$NEW" logs mcp-proxy
```

`OLD` holds the first project's name, and `NEW` names the second project. Without `mcp-proxy listening` in the log, the procedure goes no further.

**Where they are used.** Steps 3 and 4 address the project in `NEW`. `OLD` isn't needed again until step 5.

**Where they are cleared.** Step 5 stops the first project's tunnel client, removes that project, saves the new name in `.env` and unsets both variables.

```bash
docker compose -p "${OLD:?}" stop tunnel-client && docker compose -p "${OLD:?}" down &&
  sed -i."${NEW:?}" '/^COMPOSE_PROJECT_NAME=/d' .env && rm ".env.$NEW" &&
  printf '\nCOMPOSE_PROJECT_NAME=%s\n' "$NEW" >> .env && unset OLD NEW
```

The new name is now the value of `COMPOSE_PROJECT_NAME` in `.env`, and a plain `docker compose ps` lists the new project's containers.